`source` and `title` are the two labels on a Claude API `search_result` block (developer content that Claude can cite), and both travel into every citation made from that block. `title` is a descriptive name for the result. `source` needs only to be a stable string, so a URL and an internal identifier are equally valid.

```json
{
  "type": "search_result",
  "source": "kb://article-1234",
  "title": "Troubleshooting Guide",
  "content": [{"type": "text", "text": "Check the configuration settings first."}],
  "citations": {"enabled": true}
}
```

A citation drawn from this block carries `kb://article-1234` and `Troubleshooting Guide`.